**Q: Argo CD already has an Application called `mcp-tunnel`. Can my new Claude Enterprise MCP tunnel install be named `claude-connector` instead?**

A: You do need another name, but it must still contain `mcp-tunnel`, so `claude-connector` doesn't fit. Something like `mcp-tunnel-east` does.

A Helm chart install takes a name other than plain `mcp-tunnel` in three cases:

- A tunnel stack already runs in the `mcp-tunnel` namespace.
- With Argo CD, an Application or an earlier install's namespace already has that name, unless you're reusing your files after a compromise.
- You want a different release name.

Once chosen, the name replaces `mcp-tunnel` in each step and command, including as the namespace, so you would run `kubectl create namespace mcp-tunnel-east`. The substitution applies to this install only.